`--transform` is a flag of the Anthropic CLI (`ant`), the shell client for the Claude API. It takes a GJSON path, an expression that selects fields within JSON, and extracts the matching fields from the response. Since the extraction is built into `ant`, the output does not have to be piped through `jq` to get at a field.